**The San Francisco tool search example, block by block**

The tool search example for a San Francisco weather request shows the assistant content that the Claude API returns, in this order:

1. `text`: "I'll search for tools to help with the weather information."
2. `server_tool_use`: a `tool_search_tool_regex` search for `weather`.
3. `tool_search_tool_result`: a reference to `get_weather`.
4. `text`: "I found a weather tool. Let me get the weather for San Francisco."
5. `tool_use`: a call to `get_weather` with `{"location": "San Francisco", "unit": "fahrenheit"}`.

The response finishes with `stop_reason: "tool_use"`. Tool search is available on Claude 4.5 and later models.